**Questions and answers on the tax-season-organizer skill's 1099 path**

*Where does the 1099 prep package come from?*
It is Path 2 of the tax-season-organizer skill, one of the skills in Anthropic's Small Business plugin in the anthropics/knowledge-work-plugins repository on GitHub. Path 1 of the same skill is a quarterly estimated tax summary.

*Is the package tax advice?*
No. The skill has both of its documents open with the not-tax-advice line in the header, so the line appears in the document and not only in the chat.

*Which contractors does the skill count as needing a 1099-NEC form?*
Those paid USD 600 or more for services are counted as requiring one.

*What happens to someone paid slightly less?*
Payees who received between USD 400 and USD 599 are listed in a near-threshold table. They are flagged for the accountant's review, along with a note to check that no additional payments were missed.

*What does the summary count?*
It gives bullet counts of total contractors paid, the number requiring a 1099-NEC, the number missing a W-9 (the form contractors need to provide before filing), and the number flagged as near-threshold. The January 31 filing deadline is noted with the missing W-9 count.

*What is left for the accountant to do?*
The last section is a next steps checklist. It asks the accountant to collect missing W-9s, confirm unknowns, review near-threshold payees and verify corporation exemptions. It also asks for confirmation of how overlap with 1099-K forms, which the skill says PayPal and Stripe issue themselves, is handled, and for filing by January 31.